**I'm new to localization tools. Most of what I need translated lives in Google Drive. Can Claude do anything with that using General Translation?**

It can. General Translation, an AI localization platform for software teams, offers a connector for Claude that includes translation through a Google Drive integration. Three kinds of Google files are covered: Docs, Slides and Sheets. Among the connector's tools, two are tied to Drive by name: `get_google_drive_context` and `get_google_drive_translation_status`. Before using them, you sign in with your General Translation account and approve the access that Claude gets.